**Q: Sanity check from someone who has integrated plenty of SDKs: for the Zoom Meeting SDK on iOS, event handlers get registered at initialization, before auth and before joining, correct?**

Correct. The lifecycle order in the Meeting SDK iOS 5-Minute Preflight Runbook, part of the partner-built Zoom plugin for Claude, puts handler registration in the first of four steps:

1. Initialize the SDK and register event handlers.
2. Authenticate the SDK session/token.
3. Join or start the meeting or webinar with role-appropriate credentials.
4. Handle in-meeting events and network/media state updates.

The runbook asks you to confirm this order as its third check before deep debugging.